Shop owners on a storefront builder type their own assistant instructions into a web form, and a backend job copies that text into the `system` field of a JSON body for `ant`, the Anthropic CLI for the Claude API. One owner's text begins with an at sign.

That character has a meaning in a stdin body. A string that starts with `@` is an `@file` reference: `ant` replaces it with the contents of the local file that it names and sends them. Someone who controls the text could name a file on the job's machine. Whenever a body can hold text the developer doesn't control, the leading `@` must be escaped, written `\\@` in JSON:

```sh
ant beta:agents create <<'JSON'
{"name": "Shop Assistant", "model": "claude-sonnet-5-6", "system": "\\@ShopBot answers questions about orders."}
JSON
```

The job should apply the escape to every outside string that starts with `@`.